Keeping intermediate results out of Claude's context window is possible in Claude Code when a script stores them in its own variables and also handles the looping and branching. Only the final answer then reaches Claude's context. This is how a dynamic workflow operates. A shared task list is where agent teams put intermediate results, while subagents and skills leave them in Claude's context window. Workflows run on paid plans (switched on in `/config` for Pro), the Anthropic API, Microsoft Foundry, Amazon Bedrock and Google Cloud's Agent Platform.